**Targeting a workspace during OIDC token exchange**

Aiming an OIDC (OpenID Connect) federation token exchange at a particular workspace became possible in the Anthropic TypeScript SDK client on 2026-05-05, with version 0.94.0. The release just before it covered the broader authentication work. On 2026-05-04, version 0.93.0 gave the client federated workload identity, an interactive sign-in flow and profiles for auth, under the names Workload Identity Federation, interactive OAuth and auth profiles.